**The ClickUp connector for Claude can read logged hours, but it can't start or stop tracking time, right?**

That belief is mistaken. The ClickUp connector for Claude includes both `clickup_start_time_tracking` and `clickup_stop_time_tracking`. They belong to a group of five time-tracking tools in ClickUp's Claude marketplace listing:

- `clickup_get_task_time_entries`
- `clickup_start_time_tracking`
- `clickup_stop_time_tracking`
- `clickup_add_time_entry`
- `clickup_get_current_time_entry`

Two of the five retrieve information, namely a task's time entries and the current time entry. The other three act: they start tracking, stop tracking and add a time entry.